The Control Plane connector for Claude has two limits stated in its marketplace listing. Its actions are confined to the organizations that the user grants at the time of connecting. Secret values come from one of two places, being either generated by Control Plane or entered by the user in the Control Plane Console, and they are never entered in the chat.